**Getting the same campaign numbers every week without asking**

Many marketing teams look at the same campaign figures at the start of each week. Instead of requesting them every time, the team can send one Slack message to @Claude and have the report post itself on a schedule. This recurring post is the weekly campaign metrics digest in Claude Tag. It can't be built from Slack content alone: the channel needs a data warehouse connection, for example to Snowflake or BigQuery, so that Claude can run the queries that produce the numbers.